# How to pull abuse decisions, account deletions and new admin keys from the Compliance API

This request to the Compliance API lists three activity types using the `activity_types[]` filter, which cannot be combined with `exclude_activity_types[]`:

```http
GET /v1/compliance/activities?activity_types[]=abuse_decision_received&activity_types[]=account_deleted&activity_types[]=admin_api_key_created
anthropic-version: 2023-06-01
x-api-key: <your key>
```

**Step 1: read the common fields.** Each element of `data` has a `type` and an `actor`, and can have an `id` like `activity_abcd1234`, a date-time `created_at`, an `organization_id` and an `organization_uuid`. Allow `organization_uuid` to be null. That happens when an activity is not tied to an organization, with login events, logout events and calls to the Compliance API as examples.

**Step 2: branch on `type`.**

- For `abuse_decision_received`, an external anti-abuse service reported a consequential decision about a sign-in or sign-up attempt. Read `decision`, the decision applied to the session, which is `"blocked"` or `"unspecified"`. Keep `abuse_session_id` if it is present and not null: it is the anti-abuse service's opaque session identifier, provided for correlation.
- For `account_deleted`, a user deleted their account through self-service. This type adds nothing beyond the six common fields from step 1.
- For `admin_api_key_created`, an admin API key was created. The tagged ID of the new key is in `admin_api_key_id`.

**Step 3: keep paging.** Pass the response's `last_id` as `after_id` and continue until `has_more` is `false`, because a page can hold fewer than `limit` activities while more remain.